**Avoiding handwritten JSON schemas for Claude tools in TypeScript**

Writing a JSON schema by hand for every function exposed to Claude feels like writing the code twice. TypeScript developers can replace each one with a few lines that describe the input and also check whatever arguments Claude supplies:

```typescript
inputSchema: z.object({
  city: z.string().describe("The city to check"),
}),
```

That is a Zod schema, where `z` is imported from Zod, a library that declares and validates data shapes. One such schema per tool goes into `betaZodTool()`, the helper for the beta tool runner in the Claude TypeScript SDK. The helper needs at least Zod 3.25.0, which a fresh `npm install zod` provides.